**Getting entrypoint messages into CloudWatch**

For a message to reach CloudWatch from the Long-Horizon Coding Agent Demo's container, it has to go through the Python `logging` module, the only output that OpenTelemetry (OTEL) auto-instrumentation hooks. Text sent to stdout stays out of CloudWatch, which the onboarding guide says makes production issues very hard to debug. Developers editing `bedrock_entrypoint.py` in Anthropic's archived riv2025-long-horizon-coding-agent-demo repository are told to call `logger.info()` and avoid `print()`.